**Worked example: from 180+ desktop items to five folders**

A user with a crowded desktop opens a task in the Claude Desktop app, grants desktop access and types: "Please help organize my desktop. Evaluate all of the scattered files and organize based on the contents inside of them."

Claude first looks at what is there and reports a mix of project folders, screenshots, photos and documents. It posts progress updates as it categorizes each item and builds folders. In this run, more than 180 scattered items end up in five folders:

- **Screenshots:** 19 screenshots
- **Photos:** 53 photos
- **Videos:** 18 video files
- **Documents:** 24 items (notes, CSVs, forms)
- **Projects:** 75 code project folders

The closing summary also has a "Cleaned up" list. It shows that Claude removed 3 empty junk files and 4 empty folders, and consolidated the backup folders into Documents.

These default categories are open to change. The user wants finer divisions among the 75 projects and follows up: "Actually, split the Projects folder by language — Python projects in one folder, JavaScript in another, and everything else in misc." Claude restructures the folders by the user's logic, and it would do the same for someone who organizes by client, by date or by project phase.

A final request turns the single cleanup into something lasting: "Set up a Downloads folder too, and show me a simple system for where new files should go so this doesn't pile up again." With that prompt the user asks Claude for folder conventions that they can maintain afterward.